**Which models get Claude Code's full system prompt by default**

Haiku 4.5, Sonnet 5, and Opus 4.7 mark the dividing line for Claude Code's default system prompt. Those three models, and earlier models in the same families, receive the full prompt by default. Models newer than them receive the shorter prompt, in which tool descriptions are abbreviated. This split holds while the environment variable that chooses between the two prompts, `CLAUDE_CODE_SIMPLE_SYSTEM_PROMPT`, has not been set.